Mateo wrote a small dashboard for his game studio that shows each Workspace in their Claude organization. Teammates noticed one entry was absent: the organization's default Workspace. His workaround was to hard-code an extra row into the page.

No hard-coded row is needed. The Claude API's List Workspaces endpoint (`GET /v1/organizations/workspaces`, in the beta organization API) excludes the default Workspace unless the request asks for it. The optional boolean query parameter `include_default` has a default of `false`, and passing `true` puts the organization's default Workspace in the response.

```bash
curl "https://api.anthropic.com/v1/organizations/workspaces?include_default=true" \
    -H 'anthropic-version: 2026-10-21' \
    -H "Authorization: Bearer $ANTHROPIC_API_KEY"
```

Archived Workspaces are governed separately by `include_archived`, which is also `false` by default. Mateo's dashboard shows only active projects, so he leaves that one alone.